To see how a retailer's profitability compares with its rivals', an equity research associate asks Claude to add profit percentages to his model. The 3-statement-model skill in Anthropic's anthropics/financial-services repository defines four core margins for tracking operational efficiency and enabling peer comparison. Each divides a profit line by Revenue.

Gross Margin is Gross Profit / Revenue and measures pricing power and production efficiency. EBITDA Margin is EBITDA / Revenue and measures core operating profitability. EBIT Margin is EBIT / Revenue, showing operating profitability after D&A (depreciation and amortization). Net Income Margin is Net Income / Revenue, the bottom-line measure.

Margins are added only when the user asks or the template explicitly requires them. Each percentage then appears on the Income Statement directly below its profit line, such as Gross Margin % below Gross Profit.